`tool_search_tool_regex` and `tool_search_tool_bm25` are undated aliases that the Claude API accepts for the tool search server tool, and each resolves to the latest dated version. The dated forms are `tool_search_tool_regex_20251119` and `tool_search_tool_bm25_20251119`. Regex and BM25 are two search algorithms that were released together as variants, so neither one supersedes the other.